Students working on an AI Fluency assignment are assessed on how they collaborated with the AI as well as on what they produced, and the educator should make that plain to them. Being open about assessing the collaboration process, and not outputs alone, is what the Teaching AI Fluency course on Claude Academy calls pedagogical transparency.